**Carrying the working directory between bash tool commands**

Claude may request `cd /tmp` through the bash tool, then `echo 'Hello' > test.txt`, then `cat test.txt`. For the third command to read the file written by the second, the directory change has to remain in effect. Environment variables need the same continuity. Since the application, rather than the Claude API, owns the shell, it provides this by sending every command to one long-lived bash process. That arrangement is called a persistent bash session.